An engineering firm uses Vertex AI, but its employees log in through the firm's own identity provider. The cloud architect has an audience value, a project for billing and the provider's OpenID Connect details ready for the Claude desktop app.

The fit in Claude Desktop on 3P (third-party) is the Workforce Identity group of managed-configuration keys, each prefixed `inferenceVertexWorkforce`. She puts the audience in `inferenceVertexWorkforceAudience` (Workforce Identity audience) and the identity provider (IdP) details in `inferenceVertexWorkforceOidc` (Workforce Identity IdP (OIDC)). The sign-in flow is set by `inferenceVertexWorkforceAuthFlow` (Workforce Identity sign-in flow).

The billing project key is harder to spot because its name does not say "billing": it is `inferenceVertexWorkforceUserProject`, shown in the app as "Workforce Identity billing project". All four are in the Connection category and also work with the Admin Console.